A warehouse scheduling app queues its connection work overnight, and trading the customer's approval code for tokens always fails by then.

Claude Platform OAuth, in beta, answers `invalid_grant` at the token endpoint here: an authorization code lasts 5 minutes and is single use. The app should exchange it promptly after the callback.

At the code exchange, `invalid_grant` means one of these:

- The code expired or was already used.
- The person who approved has signed out.
- The code doesn't match the `redirect_uri` or the PKCE `code_verifier`. A mismatch uses up the code, so resending it with corrected values won't work.
- The customer approved again with the same scopes while their connection has a refresh token.

Send the same `redirect_uri` as in the authorization request. A refresh can return `invalid_grant` too, and that case follows the separate refresh-failure procedure.